Seven kinds of driver can explain why a financial statement line differs between periods: volume or quantity, rate or price, mix, items that are new or discontinued, items that are one-time or non-recurring, timing, and currency, meaning how FX (foreign exchange) rate changes affect translated results. Splitting a total variance across these categories is the variance decomposition step of the financial-statements skill, which ships in the finance plugin of Anthropic's anthropics/knowledge-work-plugins repository.